Plan mode in Claude Code changed in version 2.1.345. Claude now decides for itself whether to use the Explore and Plan agents, and it suggests plan mode only when the right approach is unclear. The same release changed what follows a question from Claude to the user: other actions that Claude had planned in that reply no longer run, and Claude decides again once it has the user's answer.